**Why an agent ID alone does not resume a subagent (Claude Agent SDK)**

Naming a subagent's ID in a new prompt is not enough to reach that subagent's transcript, the record of its earlier conversation. Access requires being in the same session as before, and the default behavior of each `query()` call is to open a new one. The setting that returns you to the earlier session is `resume`, which takes the session ID captured from the first query's messages, as in this Python example:

```python
options = ClaudeAgentOptions(
    allowed_tools=["Read", "Grep", "Glob", "Agent"], agents=AGENTS, resume=session_id
)
```